# Deciding whether to turn off Claude Code's web-fetch subagent

Claude Code can fetch a page in two ways. Either the built-in `web-fetch` subagent calls the WebFetch tool and reports to Claude, or Claude makes the call itself.

**First check whether it is already off.** Besides the case where you disabled it, the subagent is inactive in setups such as a connection through an LLM gateway on Claude Code v2.1.330 or later, or an installation that fetches no feature flags (Amazon Bedrock, or `DISABLE_TELEMETRY` set).

**Compare the two paths.**

| | Subagent | Claude calls WebFetch |
| :- | :- | :- |
| How much is read | Pages up to about 48,000 characters, in full | The first 100,000 characters |
| What a `PostToolUse` hook on `WebFetch` receives | The page text | An answer to Claude's question |

Neither difference forces the choice. On v2.1.290 or later you can ask Claude to fetch the next part of a long page, and a hook should be written to handle page text and answers alike.

**Turn it off when your setup depends on Claude calling WebFetch itself.** Add this to a settings file, or to managed settings for an organization:

```json
{
  "permissions": {
    "deny": ["Agent(web-fetch)"]
  }
}
```

Under `allowManagedPermissionRulesOnly`, Claude Code disregards the rule in personal settings files, and an administrator has to place it in managed settings.

**Verify in a new session.** With `claude -p` or the Agent SDK, read the `tools` list in the `system/init` event. `WebFetch` is absent from it while the subagent is in use and reappears after the change. The `agents` list names `web-fetch` in both states.